To find out which billing account funds an organization in Claude for Government, and whether any spend caps are in place, an organization owner looks in the organization admin portal under Billing. The navigation includes that tab only for organizations it applies to, which means some owners will not find a Billing entry there.